A repo with its own folder conventions can place the state of an eval hill-climbing loop (rounds of changing a Claude-powered app and rerunning a fixed eval) in any spot that fits. Inside that directory, spelling must match the default layout: `_state.json`, `baseline/`, `summary.json`, `traces/` and the fields within the files. These names are a contract and not a suggestion, because one component consumes the tree directly as it is laid out: the report generator.